**Conversation: generating test cases for a Claude summarizer**

Two engineers are planning an eval (inputs, a runner and a grader) for a Claude-powered feature that summarizes meeting notes. The feature has not launched, so it has no logs or support tickets.

**Ines:** We have the system prompt, the tool descriptions and the unit tests. I could generate the whole input set from those this afternoon.

**Marek:** That is synthesis from the codebase, the lowest-fidelity source of inputs. It is a legitimate option, but it shouldn't be done cold.

**Ines:** What goes wrong if I start from the prompt alone?

**Marek:** With nothing real to anchor on, the cases come out simplistic. You then spend time steering them toward realism, and that costs more than writing cases yourself would have.

**Ines:** So I should just write them all by hand?

**Marek:** Hand-written cases rank one step above synthesis, and five to ten off the top of your head are worth having. They usually lean toward what is salient to you, though, and away from what is frequent. If one rambling meeting stuck in your memory, several of your examples will resemble it. Treat them as a seed, and don't stop there.

**Ines:** How much seed does synthesis need?

**Marek:** Three to five real examples, plus a sentence on what makes a case hard in this domain.

**Ines:** Something like, "A case is hard when a decision is reversed later in the same meeting."

**Marek:** That works. Generate variations of your examples with that sentence in view, instead of inventing cases from the prompt.